An administrator who wants users to move to a new model, without locking them to it, can change the default model in Claude Desktop on third-party (3P). From version 20.12914.0, the new default takes the place of most earlier user picks once, at the latest on the next app start, and users may pick again after that. Timing matters: a change that lands on a device whose user hasn't yet started 20.12914.0 replaces nothing. The change itself is made by putting the new model first in the `inferenceModels` list.